**Questions about thinking tokens and cost on the Claude API**

**Is thinking billed as input or output?**
It depends on when Claude produced it. Reasoning generated in the current request is output. It also counts toward `max_tokens` and fills the context window. Thinking blocks sent back from earlier requests of the turn in progress are input, and they use the window without counting toward `max_tokens`.

**What about thinking from previous turns?**
On a model that keeps it, such as Claude Sonnet 5.6, it's billed as input and occupies the window, again outside `max_tokens`. On a model that strips it, such as Claude Haiku 4.5 by default, there is no charge for it, no window use and no effect on `max_tokens`.

**Does a block with empty `thinking` text cost nothing?**
No. A kept block is counted at the size of the full reasoning behind it. In one exchange on Claude Opus 5.5, the opening request used 64 input tokens and produced 505 output tokens, including 163 of hidden thinking. The next request came to 583 input tokens.

**Can changing top-level effort mid-conversation affect prompt caching?**
Yes, because the effort level is part of the prompt. For Claude Opus 5, Claude Sonnet 5, Claude Fable 5, Claude Mythos 5 and earlier models, a different top-level effort can cause misses on tools, system prompt and messages alike. Other models, such as Claude Opus 5.5, keep the cached tools and system prompt and can miss only on messages. Appending per-message effort keeps all three cached.